**Q: Two workspaces handled our ZDR split on the Claude API. Does the same approach carry over to Bedrock, Google Cloud and Foundry?**

Only on some. How you separate end customers eligible for zero data retention (ZDR) from the rest depends on the platform:

| Platform | One per group | Send your Anthropic account team |
| --- | --- | --- |
| Claude API, Claude Platform on AWS, Claude Models on Google Cloud (Anthropic managed) | Workspace | |
| Amazon Bedrock | AWS account | Each group's account IDs |
| Claude Models on Google Cloud (Google managed) | Google Cloud project | Each group's project numbers, saying which group each serves |
| Microsoft Foundry | Azure subscription | Each group's subscription IDs |

On Microsoft Foundry, eligible end customers go in a subscription that has Legacy ZDR. The split applies to the models that your Platform Zero Data Retention terms cover.